A retry loop in a moving company's quoting backend waits, doubles the delay, and sends the same request again. During storage setup it has been looping on a 401 error, although the first few calls of the run succeeded with the same credential.

The script is calling the Admin API for customer-owned storage in Enterprise Frontier Safeguards (EFS, in beta), which keeps a workspace's Sealed Safety Data in a bucket in your own cloud account. Those requests authenticate with an access token that has the `org:admin` scope, and such tokens are short-lived. A 401 response is the signal to get a new token.

The developer changes the loop to stop on 401, obtains a fresh `org:admin` token for an account with the admin role, and puts it in `ANTHROPIC_AUTH_TOKEN`. With an SDK or the `ant` CLI, `ANTHROPIC_API_KEY` stays unset so that the token is what gets sent.